**Decision Guide: Which Agent Security Layer Addresses the Problem?**

Anthropic's guide "Zero Trust for AI agents" treats authorization, privilege scoping and isolation as answers to different weaknesses. Matching a symptom to its layer shows where to work.

**If an agent authenticates correctly but holds more access than its job needs,** look at authorization. The guide states that perfectly authenticated agents still cause damage when their permissions are excessive. The authorization layer exists to enforce Least Agency, meaning each agent gets only the access required for its specific function.

**If the permissions are appropriate but always active,** look at privilege scoping. A permission model settles what an agent can do, whereas scoping settles when those permissions apply and how long they last. Permissions granted statically at deployment remain active indefinitely, which is persistent exposure. Granting access only when needed and revoking it automatically shrinks both blast radius and exposure windows.

**If a compromised agent could attack neighboring systems using permissions it legitimately holds,** look at resource boundaries. This risk survives even perfect access controls. Isolation mechanisms address it by blocking lateral movement between agents and restricting what a compromised one can reach.

**If isolation rests on network segments,** shift the primary control to identity. Segmentation can still reduce blast radius and noise, but the guide ranks it as a backstop: an attacker at a segment boundary will pivot through when the services beyond it accept any caller from that network. Enforcement belongs at the receiving end, where each workload carries its own cryptographic identity and each service admits only the specific callers named in its policy.